Suppose a program calls a Claude application and must have the response within a fixed time. The useful comparison is between that time limit and the duration of the entire call among the slower requests, not the median request or the first output. That measure, the whole call at a high percentile against the deadline, is the stated default of the `/claude-api latency-optimize` workflow for machine callers that have a deadline.